**Q: I only got Compliance API access recently. Can I find out who made older Security posture attestations without digging through the feed?**

You can wherever the Security posture results endpoint returns its `attested_by` field. That field holds the user ID of the person who attested, that is, who recorded how the organization stands on a control. It is readable even for attestations made before you had access.

Your key needs one of these:

- both `read:compliance_org_data` and `read:compliance_user_data`
- `read:org_audit`

The `read:compliance_org_data` scope alone lets you call the endpoint but doesn't meet the requirement for `attested_by`. Don't count on the field for every control, since the response leaves out some controls and some attestations. The user ID is personal data.